**Q: I already use Microsoft.Extensions.AI in other projects. Can Claude sit behind `IChatClient` in an MCP client, and what does the construction look like?**

Yes, and the C# Model Context Protocol (MCP) client tutorial is built that way. It creates an `AnthropicClient` from the `Anthropic` package and converts it to a Microsoft.Extensions.AI chat client:

```csharp
using var anthropicClient = new AnthropicClient(new() { ApiKey = builder.Configuration["ANTHROPIC_API_KEY"] })
    .AsIChatClient("claude-haiku-5-5")
    .AsBuilder()
    .UseFunctionInvocation()
    .Build();
```

`builder` is the result of `Host.CreateApplicationBuilder(args)`, with environment variables and user secrets added to its configuration. `AsIChatClient` takes the model name, which is `claude-haiku-5-5` in the tutorial. The `AsBuilder()` and `Build()` calls surround `UseFunctionInvocation()`, which turns on automatic tool invocation so that the client runs the MCP tools Claude requests.